**If I add `verifier` to my Agent SDK workshop breakout and forget its tools, the run fails, right?**

It doesn't fail. In the Agent SDK workshop (anthropics/agent-sdk-workshop), a sub-agent, meaning a pre-built helper agent listed in `SUBAGENTS`, still runs without its required tool categories, but it has nothing to work with. The runner prints a warning when it detects this.

`verifier` needs the `knowledge` category, `researcher` needs `knowledge` at minimum, and `procedure_runner` needs `ops`. The other three, `summarizer`, `classifier` and `writer`, need no tool categories. A matching setup in the breakout's Python `config.py` looks like this:

```python
TOOL_CATEGORIES = ["knowledge", "ops"]
SUBAGENTS = ["verifier", "researcher", "procedure_runner"]
```